On a dream resource in Claude Managed Agents, `outputs` (`Outputs` in C# and Go) carries the ID of the output memory store. A dream is the research preview job on the Claude API that reorganizes agent memory into a new store. The ID is added shortly after the status becomes `running`, once the workflow has cloned the input store. Code reading the array has to tolerate finding it empty for a brief period, as in this partial response:

```json
{
  "status": "running",
  "outputs": []
}
```